**At what point are permissions checked for a Claude Managed Agents session on Google Cloud?**

At creation. With Claude Managed Agents on Claude Models on Google Cloud (Anthropic managed), access is checked when a session or a deployment is created, not while it runs.

Suppose a developer starts a session in the morning and you revoke that developer's Google Cloud access at noon. The session doesn't stop, because the check already happened when it was created. Revoking access is therefore not a way to halt work in progress. To stop the session, send it a `user.interrupt` event, don't follow it with a `user.message` event, and wait for the status to become `idle`. You can then archive or delete the session if you no longer need it.